The periodic label check is a review of an eval's labels performed by a strong model. Its input has three parts: the cases, the rubric used for grading, and a few graded transcripts. The model is asked where a reasonable person would disagree with the label. The check is worth suggesting for evals of Claude prompts, models or configurations regardless of what an audit has found.